When the installation settings of an organization-owned Plugin show no organization-wide entry, the Plugin is inheriting the default of its marketplace. The entry is listed only when the Plugin has an organization-wide setting of its own. Settings that individual RBAC Groups hold for the Plugin belong to the same list. This is the behavior of List Plugin Installation Settings, `GET /v1/organizations/plugins/{plugin_id}/installation_settings`, in Anthropic's Plugins API, which only Claude Enterprise organizations can call.